After a surprising quarter, a senior analyst's first question is whether the case for owning the stock still holds and whether the target price can be defended. The back half of the report defined by the earnings command, in the equity-research plugin of Anthropic's anthropics/financial-services repository, is organized around that. Pages 6-7, the thesis update, cover what has changed, risks and catalysts, and the investment recommendation. Pages 8-10, on valuation, cover updated DCF (discounted cash flow) or comps (comparable companies) work if material, price target justification, and scenario analysis. The condition matters: the DCF/comps update is called for only when material. According to the repository's README, such output is draft work product that a qualified professional reviews.